Hyun-woo manages a restaurant group's purchasing. His daily supplier summary from Claude comes too often, misses a new vendor, and uses tools without asking first. He assumes he has to throw it away and start over.

Rebuilding isn't needed, because scheduled tasks in Claude (available on paid plans) can be edited. He selects **Scheduled** in the left sidebar or under **Explore**, or visits claude.ai/scheduled-task, and opens the task. There he can add the vendor to the instructions and change the cadence from daily to weekly. He can also change the approval mode, the setting that governs whether runs ask before using tools, for example from Auto to Manual. The approval mode can be edited on the web and in Claude Desktop, provided his account has modes to choose from.